A downloader for Claude Enterprise content should record where it found each ID, because the Compliance API routes on that. A `project_doc` attachment goes to Get project document content for plain text, or to Get project document metadata. A `version_id` taken from `artifacts` goes to Download artifact content or Get artifact metadata. Anything in `generated_files` belongs with Download a Claude-generated file or Get generated-file metadata. IDs from `files` and from `project_file` attachments share Download file content and Get file metadata.